Claude Sonnet 4.5 and Claude Sonnet 4 are retired Claude models, each with one platform exception. Claude Sonnet 4.5 is retired except on Amazon Bedrock (bedrock-runtime). Claude Sonnet 4 is retired except on Claude Models on Google Cloud (Google managed). Their specifications match: each has a 200K-token context window and a 64K-token max output, and each has a base price of $3 input and $15 output per MTok (million tokens).